**How long does Draining last? I need an ETA for my manager.**

*Our final workspace came off the bucket through the Admin API yesterday, and the status flipped.*

There's no date to give, because the **Draining** status has no end date. A customer-owned bucket for Enterprise Frontier Safeguards (EFS, in beta) moves to `draining` after the last workspace detaches. It means that no workspace uses the bucket now, although at least one did before.

The status can also show early, so it's no evidence that writes have ended. Measure that directly: send test requests with no sensitive data from each workspace and list the bucket's `slab/` folder until new objects stop arriving. Keep the bucket and Anthropic's access in place until your Anthropic account team confirms that Anthropic has stopped using it.